**Company-wide rollout of Claude Code mods**

*We want our internal mods available across the entire organization, beyond a single team's repository. Who does that, and through what?*

An administrator does it through managed settings. That is the route for installing an organization's mods, which are Claude Code plugins with a hooks module, when the audience is the whole organization. It differs from the team approach, where you list a mod in your own marketplace and can register that marketplace in one repository's settings so it's added for the people who work in that repository. Whichever path applies, the mod's author should run `claude plugin validate` on the mod's directory before sharing it. Mods call for Claude Code v2.1.287 or later.